Tomás, a QA engineer, wants to know right away whether a change made in Claude Code broke something, without waiting for someone to remember the test suite. He looks after a TypeScript dashboard and a Python data pipeline.

The claude-automation-recommender skill (claude-code-setup plugin) recommends test runner hooks for immediate test feedback. Hooks are commands that run automatically in response to Claude Code events.

For Jest, it recommends a PostToolUse hook that runs related tests after an edit. It detects Jest from `jest.config.js` or `jest` in package.json, and test files from `__tests__/`, `*.test.ts` or `*.spec.ts`.

For pytest, it recommends a PostToolUse hook that runs pytest on changed files. It detects pytest from `pytest.ini` or `pyproject.toml` with pytest, and test files from `tests/` or `test_*.py`.

His dashboard has `jest.config.js` and `*.spec.ts` files, and the pipeline has `pytest.ini` and `tests/`, so both qualify.